While recording traffic from a pottery studio's class-description writer, a developer expects to see two secrets on each Claude API call, as the old Python service sent. After the upgrade, the code that supplied both no longer works.

The older SDKs had room for two. A Python v1, TypeScript v0, or C# v12 client holding an API key and an authentication token sent both, the key in `X-Api-Key` and the token in `Authorization`. The SDKs for API version `2026-10-21` (Python `anthropic` 2.0.0, TypeScript `@anthropic-ai/sdk` 1.0.0, C# `Anthropic` 13.0.0) send the key as `Authorization: Bearer <key>`, the header that tokens already use. With one header to share, a client holds one credential.

The developer decides which secret the service authenticates with and passes only that one:

```python
client = Anthropic(api_key=key)
```